A single view of one customer's contact info, conversation history, key themes and outstanding items can be generated from Intercom data inside Claude Code. With the Intercom plugin installed, the user types a slash command and supplies an email address after it. The plugin's listing shows this sample:

```
/intercom:customer-360 jane@example.com
```

The command runs the skill that aggregates those four kinds of information into a full profile, which is called Customer 360.